**Getting an internal load balancer in front of the gateway on EKS**

Claude Code clients reach Claude apps gateway over HTTPS through an internal Application Load Balancer, and on Amazon EKS annotations describe it. An hour of idle time, a margin above the gateway's streaming keepalive, comes from `alb.ingress.kubernetes.io/load-balancer-attributes: idle_timeout.timeout_seconds=3600`. The AWS Certificate Manager certificate goes in `alb.ingress.kubernetes.io/certificate-arn`. The internal scheme and IP targets come from `alb.ingress.kubernetes.io/scheme: internal` and `alb.ingress.kubernetes.io/target-type: ip`. In the AWS example these annotations, along with others for address type, inbound ranges and TLS policy, sit on a Kubernetes Ingress managed by the AWS Load Balancer Controller.